**Handing text to an agent session**

Hannah works at a small software vendor and has a customer email, subject and body, that she wants her triage agent to read. She has already opened a session for the agent but has not yet worked out how to get the email into it.

A Claude Managed Agents session receives input as events. In the Python SDK, `client.beta.sessions.events.send` takes the session ID and a list of events. A user's message is an event of type `user.message` whose `content` is a list of blocks, here one `text` block:

```python
prompt = "Subject: " + ticket["subject"] + "\n\n" + ticket["body"]
client.beta.sessions.events.send(
    session.id,
    events=[{"type": "user.message", "content": [{"type": "text", "text": prompt}]}],
)
```

`session` is the object returned by `client.beta.sessions.create`. To get the answer, Hannah lists the session's events with `client.beta.sessions.events.list(session.id).data`, waits for `session.status_idle` and reads the `agent.message` events.